A research librarian wants to let her agent fetch one website, try it on a single sandbox first, and make it standard only if it works.

The NVIDIA OpenShell quickstart for Claude Managed Agents (anthropics/claude-quickstarts) shows the pattern with `example.com`. A network rule names the program and the endpoint it may reach:

```sh
openshell policy update "$sandbox" \
  --rule-name example \
  --binary /usr/bin/curl \
  --add-endpoint example.com:443:read-only:rest:enforce
```

The update prints `Policy version 2 submitted` and affects only that sandbox. She takes the rule out again with `openshell policy update "$sandbox" --remove-rule example`.

To give the rule to every new session, she adds the YAML that OpenShell stores for that command under `network_policies` in `policy.yaml`:

```yaml
  example:
    name: example
    endpoints:
      - host: example.com
        port: 443
        protocol: rest
        enforcement: enforce
        access: read-only
    binaries:
      - path: /usr/bin/curl
```

She keeps `enforcement: enforce`, because the default lets violations through.